Priya manages product launches at a company with dozens of SharePoint sites. She asks Claude for "that pricing deck from spring" and gets nothing useful, although she opened the deck herself last week.

Her request goes through Claude's Microsoft 365 connector, which searches OneDrive and, for work or school accounts, SharePoint. When it can't find a document that exists, two changes to the wording can help. The first is to search by the exact filename. The second, available with a work or school account, is to name the specific SharePoint site. Priya rewrites her message: "Find Spring-Pricing-Review.pptx on the Product Marketing SharePoint site." Someone connected with a personal Microsoft account can use the filename step, but naming a site doesn't apply, because a personal account connects only Outlook and OneDrive.